**Meetings and webinars compared: Zoom dashboard scopes**

Zoom's dashboard endpoints for meetings and for webinars run in parallel, and the granular OAuth scopes reference in the partner-built Zoom plugin (part of Anthropic's knowledge-work-plugins repository) gives each side its own scopes. A granular scope is the permission string that the reference lists beside an API endpoint. The table shows the scopes without their final segment. Every one is listed in two variants, ending in `:admin` and in `:master`.

| Task | Meeting scope | Webinar scope |
|---|---|---|
| List | `dashboard:read:list_meetings` | `dashboard:read:list_webinars` |
| Get details | `dashboard:read:meeting` | `dashboard:read:webinar` |
| Participants | `dashboard:read:list_meeting_participants` | `dashboard:read:list_webinar_participants` |
| Sharing/recording details | `dashboard:read:meeting_sharing` | `dashboard:read:webinar_sharing` |
| One participant's QoS | `dashboard:read:meeting_participant_qos` | `dashboard:read:webinar_participant_qos` |
| QoS for a list of participants | `dashboard:read:list_meeting_participants_qos` | `dashboard:read:list_webinar_participants_qos` |

The endpoint titles are less regular than the scopes. The meeting participants endpoint is called List meeting participants, while its webinar counterpart is called Get webinar participants, yet both scopes contain `list_`.

QoS (quality of service) takes four scopes in total, because the single-participant call and the list call are separated on each side. The single call uses the singular `participant_qos`, and the list call adds the `list_` prefix and the plural `participants_qos`.

All twelve scopes follow the rule that holds across the Zoom Account Dashboards group in this reference: the form is `dashboard:read:<resource>`, a suffix is always present, and no write, update or delete dashboard scope appears.